The unified Claude experience usually treats plain text and code files differently from other attachments: the app reads the file itself and sends the text along with the message. That text skips Inference hooks file checks (beta, Claude Enterprise), which let an organization's AI security server allow or deny covered uploads, and it can be stored before the server answers. When the app uploads a copy of the file as well, a deny of that copy might not stop the text.